**Q: Resource block fields for Agent SDK tool results? And can I send binary from Python?**

A resource block returned by a Claude Agent SDK custom tool has `type: "resource"` and a nested `resource` object with these fields:

- `uri`: a string that identifies the content, in any URI scheme.
- `text`: the content, when it is text.
- `blob`: the content encoded as base64, when it is binary.
- `mimeType`: an optional string.

Supply either `text` or `blob`, never both in the same block.

Binary resources don't work from Python. The `blob` field is TypeScript only: the Python SDK drops binary resources from the tool result and logs a warning, so the content never reaches Claude. Python handlers can still return resource blocks that use `text`.